**Timeline: from prerequisites to first install of the Linear × Claude Managed Agents bridge**

The quickstart in `managed-agents/linear` of anthropics/claude-quickstarts links a Linear workspace to a Claude Managed Agent, an agent that Anthropic runs. The stages below follow the guided setup.

**Stage 1: prerequisites.** The operator has Bun and the `ant` CLI 2.0 or later, which installs with `brew install anthropics/tap/ant`. A public HTTPS tunnel such as ngrok is needed, and so are admin rights on a Linear workspace. Anthropic auth comes from running `ant auth login` once or from an API key obtained at platform.claude.com. The code requires `@anthropic-ai/sdk` ≥ 1.0.0.

**Stage 2: three commands.**

```bash
cd managed-agents/linear
bun install
claude "walk me through setting this up"
```

**Stage 3: the walkthrough.** Having read the project's `skill.md`, Claude covers the Linear OAuth app, the agent and webhook, the env vars and `bun run dev`, in the order that works.

**Stage 4: the server runs.** The Bun server and its routes are in `src/main.ts`. Linear OAuth, with `actor=app` and a single-use `state`, is implemented in `src/oauth.ts` together with the token store.

**Stage 5: the first install.** The first Linear workspace to install becomes the owner of the bridge. The rule exists because no login guards `/oauth/authorize`, and every mention from an installed workspace runs a session on the operator's Anthropic credentials.

**Stage 6: later installs.** Any other workspace that installs is refused and revoked, unless the operator sets `LINEAR_ALLOWED_ORG_IDS` in `.env` to serve more than one workspace.